Oskar runs the tooling for a small game studio. The team has moved to a newer setup, but people keep starting fresh sessions from last year's one out of habit. He wants to retire the old setup so that no new session can come from it.

The beta Environments API of the Claude platform has an Archive Environment endpoint for this. It takes the environment's ID and a `POST` to the `archive` path:

```
POST /v1/environments/{environment_id}/archive
```

Archived environments cannot be used to create new sessions, which is the effect Oskar is after. Archiving is a separate operation from deletion, which uses `DELETE /v1/environments/{environment_id}`. Oskar should finish any configuration changes first, because an archived environment cannot be updated either.